When an `agent.tool_use` event in Claude Managed Agents (beta) is pending, the missing piece may be a tool result that your own sandbox has yet to return. This can happen in a self-hosted sandbox. The same setup leaves one retention decision with you: whether to keep or remove the copies of tool inputs and outputs held on your infrastructure.